A recipe app has thousands of user-submitted dishes that need tidy descriptions. Its Rust developer decides to send the prompts to Claude in bulk, and his first thought is to reuse `MessageCreateParams` values as the entries.

That is the wrong type for the job. Bulk submission goes through the Message Batches API, and in the Claude API Rust SDK each request in a batch takes a `BatchCreateRequestParams`, not a `MessageCreateParams`. He builds one per prompt, setting the model, the messages and the token limit:

```rust
use anthropic::types::messages::batches::BatchCreateRequestParams;

let prompt = "Write a description of a lentil soup";
let params = BatchCreateRequestParams::builder()
    .model("claude-opus-5-6")
    .messages([MessageParam::user(prompt)])
    .max_tokens(16000)
    .build();
```

Here the model is `claude-opus-5-6`, `MessageParam::user(prompt)` makes the user message, and `max_tokens` is 16000. The finished `params` value then goes into a `BatchCreateRequest` along with a custom ID.